A homework helper shows a blank bubble until the first words of an answer arrive, and its mobile client gives up if the wait runs long. Calls pass through LiteLLM on their way to Claude. The team is planning a move from Claude Sonnet 5 to Claude Opus 5.6.

This app matches a specific step in the Claude Opus 5.6 migration: show progress and avoid timeouts. The step applies to Messages API code coming from Claude Opus 5.5, 5, 4.8, 4.7, 4.6, 4.5, 4.1, Claude Sonnet 5.5, or Claude Sonnet 5, when any of three conditions holds:

- You stream summaries.
- You use LiteLLM.
- You have a client that waits for text.

The homework helper meets the last two. Its team should give students a visible sign of progress in place of the empty bubble and review the client's timeout before production traffic moves.